Suppose a refused Claude API request had no `thinking` field, and the retry on a fallback model should turn thinking off explicitly while redeeming a fallback credit token (beta). That change is accepted even though `thinking` normally must match. The allowance ends when the same retry omits a field that the fallback model rejects, such as `output_config.task_budget`, using a token from a `server-side-fallback-2026-07-01` request. Where permitted, the value to send is:

```json
{"thinking": {"type": "disabled"}}
```